# How to Check and Mark Up a Page with SearchFit SEO

SearchFit SEO, a free plugin from the Claude plugin marketplace, is an AI-powered toolkit for search engine optimization (SEO). By its listing's description, it puts professional-grade search optimization inside Claude Code. These steps use it to evaluate a page and add structured data.

**1. Score the page.** Run this command for a quick evaluation:

```
/seo-check
```

It works on any HTML page, and the result is a scored SEO evaluation.

**2. Generate the markup.** To get structured data in JSON-LD format, run:

```
/generate-schema
```

The output is ready to paste. Article, Product, FAQ and HowTo are among the supported schema types, and the listing says there are more. A page of questions and answers, for instance, would be a match for the FAQ type.

**3. Ask for a site audit in plain language.** Slash commands are one way to use SearchFit SEO, and ordinary requests are another. A user can type:

```
audit example.com for SEO issues
```

The skills relevant to the request then activate automatically, so nobody has to pick one by name. A planning request such as "create a content strategy for my blog" works the same way.